**`"by_plugin"` on older Claude Desktop versions**

`"by_plugin"`, the `installationPreference` value that sets a level per plugin in Claude Desktop on 3P, should be applied only after every device has been updated. Versions earlier than 20.3155.0 ignore the whole marketplace entry. They add none of the marketplace's plugins. A device that already has the marketplace keeps its plugins, even those marked `"not_available"`, the level meant to hide a plugin and stop it from loading.